Each time a homeowner submits a form on a solar installer's quoting site, a new agent run has to begin. The setup script saved the agent's ID and its version number, and the developer wonders which of them the run needs.

A run in Claude Managed Agents is a session, and it requires an agent that already exists. The Python SDK's `client.beta.sessions.create` (beta namespace) accepts that agent in either of two forms: the bare ID, or a dict that also states the version.

```python
# Plain ID
session = client.beta.sessions.create(
    agent=agent.id,
    environment_id=environment.id,
    async_tools={"type": "enabled"},
)

# Dict including the version
session = client.beta.sessions.create(
    agent={"type": "agent", "id": agent.id, "version": agent.version},
    environment_id=environment.id,
    async_tools={"type": "enabled"},
)
```

Both calls pass `environment_id` and `async_tools={"type": "enabled"}` alongside the agent. Agents are persistent, so `agents.create` stays in setup and the form handler only creates sessions from the stored ID.